Download Skill Version Content is an endpoint in the beta section of the Claude API reference. Its method and path are shown here:

```
GET /v1/skills/{skill_id}/versions/{version}/content
```

A call to it returns the content of one version of a skill, packaged as a zip archive. The two placeholders in the path say which skill and which of its versions to fetch.